Community-written extensions are a feature of a note-taking app, and a proposal on its Java team would let each extension add its own name-value pairs to the app's requests to Claude. The plan is to forward them through the Anthropic Java SDK's methods for undocumented parameters: `putAdditionalHeader()`, `putAdditionalQueryParam()` and `putAdditionalBodyProperty()`.

```java
.putAdditionalHeader(nameFromExtension, valueFromExtension) // untrusted input
```

Two behaviors make this unsafe. A value given to a `putAdditional` method can replace a value that the client sets, a header for example. And when the same name has already been set on the builder, the SDK can send both values, so the later call is no dependable way to overwrite the earlier one. For security reasons, these methods must be used only with trusted input data. The team should keep extension-supplied names and values away from them and pass only pairs that its own code defines.